**Q: I thought Claude's text editor tool could only touch files that already exist, so I've been making empty placeholder files first. Is that step needed?**

Skip it. The text editor tool (`str_replace_based_edit_tool`) has a `create` command, which lets Claude make a new file with specified content. Three parameters come with it: `command`, which must be `create`; `path`, the location where the new file should be created; and `file_text`, the content to write. A call that starts a unit test file could have this `input`:

```json
{
  "command": "create",
  "path": "test_primes.py",
  "file_text": "import unittest\nimport primes\n"
}
```

The tool runs client-side in your environment, so your application takes `file_text`, writes it at `path`, and reports back to Claude.